**Q: I'm new to the Anthropic Terraform provider and found something called `anthropic_beta_claude_tag_bundle_target`. What does it actually represent?**

It is a data source in the `anthropics/anthropic` provider that represents one Bundle attached to one Slack channel or one Slack workspace. That single attachment is called a Bundle Target. It has its own identifier, starting with `btgt_`, which is separate from the Bundle's identifier, starting with `capp_`.

Slack channels and Slack workspaces are the two kinds of target the data source lists, and its documentation notes that more types of target can be added. The provider itself is public beta, pre-release software, and Anthropic warns that there may be breaking changes that require updates to your configuration.